**Practice problems: messages and blocks in the Anthropic Rust SDK**

These exercises use the beta Anthropic Rust SDK for the Claude API. Answers follow each one.

**1.** You have PNG bytes in `chart` and an uploaded document with ID `file_abc123`. Write one user message that contains both and a question.

```rust
let question = MessageParam::user([
    ImageBlockParam::from_bytes(chart, Base64ImageSourceMediaType::Png).into(),
    DocumentBlockParam::from_file_id("file_abc123").into(),
    ContentBlockParam::text("How do these compare?"),
]);
```

Image and document blocks get `.into()`, and the text block is written directly. Had the image been online or base64-encoded, `ImageBlockParam::from_url` or `ImageBlockParam::from_base64` would apply.

**2.** Name the builder calls that add a system prompt, adaptive thinking and high effort.

Chain `.system("Be brief.")`, `.thinking(ThinkingConfigAdaptive::new())` and `.output_config(OutputConfig::new().effort(EffortLevel::High))` onto `MessageCreateParams::builder()` before `.build()`.

**3.** A program prints `message.text()` but should display thinking too. What changes?

`text()` returns the reply's text. For other content, iterate over `&message.content` and match: `ContentBlock::Thinking(block)` exposes `block.thinking`, `ContentBlock::Text(block)` exposes `block.text`, and `_ => {}` covers remaining block types.

**4.** After the first answer, the user asks a follow-up. Complete the exchange.

```rust
let reply = client.messages().create(&params).await?;
let params = params
    .add_message(reply)
    .add_message(MessageParam::user("Which difference is largest?"));
let reply = client.messages().create(&params).await?;
```

The first call borrows `params`, leaving it usable. The reply is added before the new user turn, and the second call sends the extended conversation.